**Q: Just confirming before I try the Sentry autofix quickstart: the agent can't mark a Sentry issue resolved or reassign it, and it can't browse the web?**

Both are right. In the Sentry autofix quickstart from anthropics/claude-quickstarts, the only Sentry tools enabled are the ones that read, plus Seer, Sentry's root cause analysis. The agent therefore has no way to resolve or reassign issues itself; Sentry resolves an issue when a release contains the merge commit of the pull request you merged.

The web tools are turned off as well. On the network side, the session's environment denies outbound traffic except to three destinations: GitHub, package registries and the Sentry MCP server.